**The `url` field for a server behind an MCP tunnel**

`url` is the single value in a Messages API request that reflects an MCP tunnel, the Claude Platform research preview for private Model Context Protocol (MCP) servers. Its host takes the form `<subdomain>.<your-tunnel-domain>`. Everything else in the `mcp_servers` entry follows the standard format of the MCP connector, the Messages API feature for remote MCP servers. In Python, with the subdomain `echo`:

```python
mcp_servers=[
    {
        "type": "url",
        "url": "https://echo.YOUR_TUNNEL_DOMAIN_HERE/mcp",
        "name": "echo",
    }
]
```